**Q: My Claude Code stream shows events for `SessionStart` hooks but nothing for my other hooks. Are they broken?**

Probably not. Claude Code always puts `SessionStart` and `Setup` hook events in the output stream, with no flag needed. To include other hook lifecycle events, pass `--include-hook-events`, which requires `--output-format stream-json`:

```bash
claude -p --output-format stream-json --verbose --include-hook-events "query"
```

There is an exception to keep in mind when you read the results. Some hook events, such as `Notification`, `SessionEnd`, `PreCompact` and `PostCompact`, never produce a `hook_started` event, even when the flag is on.